**`a migration still waits for {lock}`**

The message `a migration still waits for {lock}`, repeated in the migration log of self-hosted Claude Managed Agents, means that another transaction is blocking the database migration. A repeated `the database ended a migration's wait for {lock}` has the same meaning. Let the blocking transaction finish if you can, because ending it discards its uncommitted work.